Infrahub is the name of a plugin for Claude Code that appears in the Claude plugin marketplace on claude.com, at claude.com/marketplace/plugins/infrahub. Its stated purpose is to support developing on top of Infrahub, so the plugin carries the same name as the thing that developers build on. The listing describes it as "A Claude Code plugin to support developing on top of Infrahub."